A `wrkspc_` ID seen in the `anthropic-workspace-id` response header may match nothing in a plain List Workspaces result on Claude Platform. That happens when the ID belongs to the organization's default workspace, which the listing omits unless asked. The ID is valid all the same: Get Workspace accepts it, and so does Update Workspace, except for a name change. To bring the entry into the listing, pass `include_default=true`.